Anyone writing a handler for a Claude Messages API stream of Server-Sent Events (SSE) has two levels to track. The outer level is the message: one event opens it, and two close it. The inner level is a content block, which begins, receives content and ends between those outer events. By name, the opener is `message_start`, the block's life cycle is `content_block_start`, `content_block_delta` and `content_block_stop`, and the closing pair is `message_delta` and then `message_stop`.